Marta coaches a youth swim team. One of her assistant coaches, a close friend, has gone quiet and said some things that worried her. Marta isn't struggling herself, so she assumes a crisis line isn't meant for her, and she has been rehearsing on her own what to say to him.

Crisis helplines, including the ones Claude points to, also take contacts from people who are concerned about someone else. A crisis helpline is a free service staffed by trained responders, and they can give Marta guidance on how to approach the situation and how to be helpful to her friend. She can find one at claude.findahelpline.com. If her friend were in immediate physical danger, the right call would be emergency services: 911 in the US and Canada, or 112 in much of Europe.